Changing the policies on a Zoom Phone call queue is split across three endpoints, and the partner-built Zoom plugin for Claude lists a separate granular OAuth scope for each, ending in either `:admin` or `:master`. Deletion, through Delete a CQ policy setting, uses `phone:delete:call_queue_policy`. Editing, through Update a call queue's policy subsetting, uses `phone:update:call_queue_policy`. Adding, through Add a policy subsetting to a call queue, uses `phone:write:call_queue_policy`.